**Worked example: surveying pre-release Claude features for a team**

Priya leads a small team that uses Claude, and she is asked which of Anthropic's features are still pre-release. She knows that Anthropic offers some Claude features ahead of general availability under two labels, beta and research preview. Both mark a feature as still evolving, and they differ in the stage of development they describe.

She opens "Available beta and research preview features" in the Claude Help Center, the article whose table lists such features across Anthropic's products by name, category and status. Going down the category column, she notes seven groups: API and developer, Claude Code, Artifacts, Enterprise admin, Connectors, Projects and Meetings.

Next she reads the status column. Although the article's title mentions both labels, each row is marked Beta. She reports to the team that everything on the list is at the more advanced of the two stages, the one Anthropic considers stable enough for regular use while refinement continues.

One teammate wants to start on an Artifacts feature immediately. Priya asks him to click its name in the table first and read the linked article, because availability of beta and research preview features varies by plan and that article confirms which plans support the feature.